Slow, manual data collection at Stanford Children's Hospital prompted an idea: combine AI with the expertise of clinicians, and pulling registry answers out of medical records (clinical data abstraction) could become quicker, cheaper and better in quality. The name given to that pairing is "hybrid intelligence," and the company that grew from it is Carta Healthcare. Anthropic's customer case study lists Carta as a North American healthcare business of medium size that works with the Claude Platform through its partner AWS.